**`between_tools` on Claude Sonnet 5.6**

`between_tools` is a value of the `thinking.type` parameter in Anthropic's Messages API, and it skips up-front thinking, the reasoning that Claude does before it answers. Claude Sonnet 5.6 (`claude-sonnet-5-6`) does not accept it. Anthropic's changelog entry of December 21, 2026 states that requests setting `thinking.type` to `between_tools` return a 400 error on Sonnet 5.6, a model on which thinking is always on and can't be turned off.